**Filling in the document that points to the token issuer**

Kwame is finishing a ticketing connector for Claude and must write the small JSON file that says what his server is and who hands out its tokens. He is unsure whether to enter his homepage or something narrower.

The file is the protected resource metadata (RFC 9728), which Claude fetches after an MCP server answers `401`. Its `resource` field is the MCP endpoint URL, and it must match the MCP URL that the user adds in Claude. Its `authorization_servers` field lists the real issuer. Anthropic's lazy-authentication example, an Express server in TypeScript that defers sign-in until a protected tool is called, builds it this way:

```ts
function protectedResourceMetadata() {
  return {
    resource: `${BASE_URL}/mcp`,
    authorization_servers: [BASE_URL],
    bearer_methods_supported: ["header"],
  };
}
```

The example lists `BASE_URL` because it is its own issuer. Kwame enters his actual issuer there instead.